**We have an MCP server that doesn't do prompts. What's the right reply when a client asks it for the prompt list anyway?**

Reply with `MethodNotFoundError`, JSON-RPC code -32601. Version 2026-07-28 of the Model Context Protocol (MCP) specification uses this very case as its illustration: a client calls `prompts/list` although the server never advertised the `prompts` capability. Since the method is gated behind a capability the server did not advertise, it counts as a method the server does not implement. An error object for it looks like this:

```json
{
  "code": -32601,
  "message": "Prompts not supported",
  "data": {
    "reason": "Server does not support the prompts capability"
  }
}
```

The `data` field is optional for this error, and the sender defines what goes in it.